**Q: Am I right that Elation Health meant Clinical Insights for use during appointments too, not only for prep beforehand?**

Yes, it targets both moments. Kyna Fong, CEO and Co-Founder of Elation Health, said Clinical Insights was built to tackle the hardest part of chart review in primary care, which she identified as pre-visit prep and in-visit review. In her words, those are the times "when clinicians need instant clarity on what's changed and why it matters." Clinical Insights is the feature in Elation's electronic health record that summarizes a patient's chart for the clinician, and Anthropic's customer story reports that Claude Haiku 4.5 powers it.